An experiment flag in a car dealership's sales chat, built on Claude Haiku 5.5, omits older reasoning from requests for half the customers. The experiment ends, the flag is switched off, and conversations still in progress get their omitted reasoning back. Those conversations then break.

Claude Haiku 5.5 is a model with preserved thinking: the Claude API checks each replayed `thinking` block against the conversation recorded in its `signature`. A removed block has to stay removed, because putting it back invalidates the thinking produced while it was gone. Here that covers all the reasoning from the turns that ran under the flag.

The fix is to record the removal with each conversation instead of deriving it from the flag's current value. Chats that were stripped keep going out stripped, and only conversations started afterwards carry their full thinking.